Your own Java class, already populated, comes out at the end of a short stream over the response content when you use structured outputs with the Claude Java SDK. Stream the content blocks, flatten them to their text blocks, take the first one or throw if there is none, and finish with `.text()`. Despite its name, that closing call yields the typed object, because the response is a `StructuredMessage<T>`.

```java
// params was built with .outputConfig(Ticket.class)
StructuredMessage<Ticket> response = client.messages().create(params);
Ticket ticket = response.content().stream()
    .flatMap(block -> block.text().stream())
    .findFirst().orElseThrow().text();
IO.println(new ObjectMapper().writeValueAsString(ticket));
```